Under `core_metrics`, a Claude Code Analytics API record nests its productivity figures. `num_sessions` is the number of distinct Claude Code sessions initiated by the record's actor (a user or API key). `lines_of_code.added` and `lines_of_code.removed` are totals across all files that Claude Code changed. Commit and pull request counts complete the object:

```json
"core_metrics": {
  "num_sessions": 5,
  "lines_of_code": {
    "added": 1543,
    "removed": 892
  },
  "commits_by_claude_code": 12,
  "pull_requests_by_claude_code": 2
}
```